Rasmus is annoyed. His Model Context Protocol (MCP) proposal has been ready for weeks, yet one that became ready later appears above it on a meeting agenda, and he suspects a mistake.

Formal reviews of SEPs, the proposals for the MCP specification, take place at regular Core Maintainer meetings during the review window. Release managers build each agenda from the SEP review queue in this order:

1. Proposals ready for formal review come before pre-reviews.
2. Within each of those two groups, roadmap-aligned proposals come first.
3. Among proposals with the same roadmap alignment, the oldest readiness date comes first.

Waiting time is only the third criterion, so a newer roadmap-aligned proposal in the same group outranks his if his isn't aligned. When release managers make an exception to this order, they record the reason in the queue, where Rasmus can check it.